CLAUDE.md files in Claude Code load into every conversation. Skills, the folders of task instructions defined in `SKILL.md` files, behave differently: they load on demand, when they match your request. That difference decides where an instruction goes. If Claude should always use TypeScript's strict mode, the rule belongs in CLAUDE.md rather than in a skill.